The lone operations engineer at a small robotics firm hears that leadership wants numbers on how the AI coding assistant affects output. She braces for a week of wiring up exports and building a reporting pipeline.

Claude Code contribution metrics, which Anthropic introduced in public beta on January 29, 2026, need none of that. They track pull requests and code committed with Claude Code's help, and they appear in the existing Claude Code analytics dashboard. No external tools or data pipelines are required. An organization installs Anthropic's GitHub App and authenticates to its GitHub account, and the metrics populate on the dashboard automatically.

Access is the detail to check. The dashboard is accessible to workspace admins and owners, so the numbers leadership wants would be viewed by someone holding one of those roles.